`cache_control` belongs on the last block whose prefix is identical across all the Claude API requests meant to share a prompt cache. The prefix here means everything from the start of the prompt through that block. When a prompt ends in a varying suffix, such as timestamps, per-request context or the incoming message, the right position is the end of the static prefix and not the varying block.